The `/performance-review` command in Anthropic's human-resources plugin (anthropics/knowledge-work-plugins) has three modes, each producing a different document:

```
/performance-review self-assessment       # Generate self-assessment template
/performance-review manager [employee]    # Manager review template for a specific person
/performance-review calibration           # Calibration prep document
```

The `manager` mode is followed by the employee being reviewed. When the user runs the command without naming a mode, the skill instructs Claude to ask what type of review the user needs.